Two brothers in Ohio both use Claude. Devon sees a page for his bank balances in the side menu, while Andre, who uses his employer's Team plan, can't find anything like it.

The page is Personal Finance, which links financial accounts to Claude, and Andre's plan explains the gap. Personal Finance is in beta on Pro, Max, and Ultra plans, and only in the US. Free, Team, and Enterprise plans don't have it. On an eligible plan it works in Claude on the web, Claude Desktop, Claude for iOS, and Claude for Android.

Even if Andre had a Pro, Max, or Ultra plan, he might not find it right away. Anthropic is rolling Personal Finance out gradually, so an eligible user may not see it yet.